# How Satispay set up Claude Code for its engineers, step by step

These steps describe what the payment network Satispay did, as reported in Anthropic's case study.

1. **Ship it by default.** IT support ran the rollout and took it from decision to full coverage in 30 days. Claude Code went to every engineering laptop through the managed device fleet, ready on an engineer's first day and requiring no configuration.

2. **Open the range of uses.** Engineers applied it to new code, changes to existing services, navigation of unfamiliar code, and a Claude review pass before a human reviewed the change.

3. **Control cost at the budget level.** Spend was not managed per seat. Engineers chose Opus or Sonnet by task, with the full 1M-token context window, and did not pause to defend using a more capable model.

4. **State who is accountable.** AI proficiency was added to the engineering performance framework, alongside an explicit rule that engineers own what lands in the repository. In CTO Fabio Rapposelli's words, "The model is an accelerator, not an authority."

5. **Turn repeated work into reusable assets.** Standard Java scaffolding for new services and tests began from an encoded pattern rather than a blank file, and modernization approaches were packaged into subagents so the next team inherited them. AWS Lambda functions for data transformation, formerly handwritten, were generated from a specification by an internal subagent connected to an MCP server. That took the work from three to five days to under an hour.

The case study reported adoption above 90% of engineers, with Claude generating more than 75% of each month's committed code.